A badge reading "90% MCP Compliant" on a Model Context Protocol (MCP) SDK shows the percentage score that the SDK earned from its conformance test results. That score clears the 80% threshold of Tier 2 but falls short of Tier 1, which demands 100%. Tier 3, the Experimental level, sets no minimum at all. The badge and thresholds come from the compliance scoring rules of SEP-1730, created on 2025-10-29 and preserved as a historical record.